**Q: I assumed the Canopy app from Anthropic's re:Invent 2025 coding-agent demo was specified as mobile-first. Is that right?**

No. In the Canopy build plan (prompts/canopy/BUILD_PLAN.md in the archived anthropics/riv2025-long-horizon-coding-agent-demo repository), mobile and tablet layouts must be responsive, but the wording is "functional, not primary target."

The user-experience criteria put their numbers on speed. The first page load should take under 2 seconds and be instant after that, and switching views should take under 200ms. Keyboard-only usage must be fully supported. Empty states, the screens shown when there is nothing to list yet, should guide users to their next actions, and error messages should be helpful and actionable. The same list asks for smooth drag and drop, quick and intuitive issue creation, and clear, predictable navigation.